Hannah, product counsel at a travel app company, keeps learning about releases a few days before they go out. She can't read the ticket system every morning and wants something to watch it for her.

The Product Counsel Plugin in Anthropic's claude-for-legal repository includes a scheduled agent named launch-watcher. It watches the launch tracker (Jira/Linear) for upcoming launches that likely need legal review. To pick them, it filters tickets with launch dates in the next 30 days according to the calibration table, which is the record of company risk judgments built by the plugin's cold-start interview.

Its default cadence is daily. That sets it apart from the plugin's commands, such as `/product-legal:launch-review`, which run only when someone invokes them while working a matter. The launch-watcher agent runs on a schedule and covers what moves while Hannah isn't looking.